An enterprise that deploys Claude Cowork has to answer three questions: who may hand work to Claude, which tools Claude has for doing it, and how admins can see what is going on. The answers are, in order, identity controls, connectors, and observability. Together these make up the delegation infrastructure, which is built in the technical setup phase of the rollout.